A developer who wants to get an application running on Amazon Web Services can use a Claude plugin that covers the design, the price and the rollout. It recommends an architecture, estimates what that architecture will cost, and deploys it by way of Infrastructure as Code, abbreviated IaC. That plugin appears in the Claude plugin marketplace under the name Deploy on AWS.